A finance teammate who holds the organization billing role on Claude Platform can view billing information in every workspace without being added to each one. That view comes from a workspace role that is passed down from the organization level and that nobody can hand out manually. The role's name is Workspace Billing, and holding the organization billing role is the only way to get it.